**Q: I added hooks to my Python Agent SDK options, but I see nothing about them while iterating over messages. Aren't they supposed to show up there?**

Not by default. Two separate `ClaudeAgentOptions` fields are involved. The `hooks` field holds the hook configurations that intercept events. Its type is `dict[HookEvent, list[HookMatcher]] | None`, and it defaults to `None`.

Whether hook activity appears in the stream depends on `include_hook_events`, a boolean that defaults to `False`. Set it to `True`, and hook lifecycle events arrive in the message stream as `HookEventMessage` objects.

```python
from claude_agent_sdk import ClaudeAgentOptions

options = ClaudeAgentOptions(include_hook_events=True)
```

Pass your `hooks` dictionary in the same options object.